**Going beyond the MCP basics**

Developers who want more depth on the Model Context Protocol (MCP) than an introduction provides have a second course available on Claude Academy. The beginner course, Introduction to Model Context Protocol, has 10 lessons and builds servers and clients with the Python SDK. The further course runs to 11 lessons with one quiz, and its title is "Model Context Protocol: Advanced topics".